**Upgrading from Claude Sonnet 5.6 to Claude Opus 5.6. Leave Sonnet in place as the fallback?**

No. When your starting point is Claude Sonnet 5.5 or Claude Sonnet 5.6, replace any Sonnet model that you name as a fallback (the model that retries a refused request) or as an advisor for the advisor tool. The permitted fallback models for Claude Opus 5.6 are `claude-opus-5-5`, `claude-opus-5`, and `claude-opus-4-8`.

Other starting models have a different advisor step. Code moving from Claude Opus 4.8, 4.7, 4.6, or Claude Sonnet 5 should pair the advisor tool with a supported advisor, and it should expect the advice to be encrypted.